# How to learn an unfamiliar codebase with Claude Code

These steps use example prompts from the Claude Code prompt library. Substitute your own file, function and feature names.

**1. Get the overall shape.** Begin with a broad request:

```
give me an overview of this codebase: architecture, key directories, and how the pieces connect
```

**2. Locate a behavior.** A plain question works when you know what happens but not where, for example `where do we validate uploaded file types?`.

**3. Have a hard file explained.** The explanation can be a document instead of a chat reply:

```
explain what src/scheduler/queue.ts does and how data flows through it. write it up as an HTML page with a diagram, then open it in my browser
```

**4. Find out why the code looks the way it does.** Point Claude Code at the file's past:

```
look through the commit history of internal/auth/session.go and summarize how it evolved and why
```

**5. Follow a user action from end to end.** This style suits people who aren't engineers. Stating your role is part of the prompt: `I am a PM. walk me through what happens when a user clicks Export to PDF, from the UI down to the result`.

**6. Measure the impact of a change before making it.** For a removal, ask `what would break if I deleted the retryWithBackoff helper?`. For an addition, ask `which files would I need to touch to add a dark mode toggle to settings?`.

**7. Request a plan with edits held back.** When your first real change spans several files, say explicitly that nothing should be modified:

```
plan how to refactor the payment module to support multiple currencies. list the files you would change, but don't edit anything yet
```